Beginning with low-risk work and dodging the high-risk tests is called the Ostrich Pattern. High-risk assumptions stacked one after another form the Dependency Chain. Having more than 2-3 assumptions scored 4-5, the unlikely end of a 1-5 risk scale, is the Multiple Miracles, and a 4-5 assumption with no readout until past 18 months is the Late High-Risk Problem. Claude is told to identify these four red flags during Risk Profile Evaluation, Phase 4 of the Risk Assessment and Assumption Analysis skill in Anthropic's Bio-Research plugin.